Before release, the developer of a logging middleware for travel-booking agents wants proof that her code doesn't disturb the conversations passing through it to the Claude API. She needs a test that fails visibly whenever the middleware alters history.

The relevant mechanism is the prefix check on Claude models with preserved thinking. A change to the system prompt, tools, or an earlier message can make the thinking after it invalid, and the request can get a 400 error. Rewrites by a library, proxy, or gateway are such changes, and callers might be unable to see or fix them.

For the test, she should set `prefix_mismatch_behavior` to `"error"`. With that value, every Claude model with preserved thinking gives the error, so she can test with any of them. Running multi-turn conversations that include thinking through the middleware then exposes rewrites that fail the check.